**Response shape for Get Compliance Settings?**

In the Claude API, `GET /v1/organizations/compliance_settings` returns an `OrganizationComplianceSettings` object with two fields:

- `type`: the value `"compliance_settings"`, which labels the kind of object.
- `state`: a `ComplianceSettingsState`, which tells you whether the Compliance API is enabled for the organization.

The `state` value is itself an object with its own `type`, either `"enabled"` or `"disabled"`. A typed model for the response therefore has an outer `type` that is `"compliance_settings"` and a nested `state.type` that holds the answer. For an organization with the Compliance API on, the body is:

```json
{
  "state": {
    "type": "enabled"
  },
  "type": "compliance_settings"
}
```